**One of our Compliance API session records has `product_surface` set to just `office_agents`. That means Microsoft Office, right?**

It may not. A bare `office_agents` value leaves the app unidentified and can come from Claude for Microsoft 365 or from Claude's Google add-ins.

Both product groups are returned by the local session endpoints (`/v1/compliance/apps/sessions/local`, Claude Enterprise only). Claude for Microsoft 365, running in the desktop or web apps, uses `office_agents/excel`, `office_agents/powerpoint`, `office_agents/word`, or `office_agents/outlook`. The add-ins running in Google Docs, Google Sheets, and Google Slides use `office_agents/google_docs`, `office_agents/google_sheets`, or `office_agents/google_slides`. Only the suffixed forms name the app. Microsoft 365 coverage is stable, and Google add-in coverage is in beta.